`-env` selects the environment whose keys `cma-server-admin list-keys` shows in self-hosted Claude Managed Agents. These environment keys are what workers authenticate with, and a database restore returns them to their state in the backup. Because the flag takes an environment ID, you run the command once for every ID that `ant beta:environments list` returns, from the old archive's top directory:

```bash
echo "$ANTHROPIC_API_KEY" | ./cma-server-admin list-keys \
  -base-url http://127.0.0.1:8400 -env env_01595EKxaaTTGwwY3kyXdtbs \
  -key-file - -all
```